A new faculty member wants several related projects for incoming students, all drawing on the one thing his lab does best. The Parameter Fixation Strategy skill in Anthropic's bio-research plugin calls such a set a "Project Ensemble": possible projects that share one core fixed parameter, X, while the other project choices vary. The template reads:

```
Core Fixed: [X]

Possible Projects:
1. [X] + [A] + [B1] → [Outcome]
2. [X] + [A] + [B2] → [Outcome]
3. [X] + [C] + [B1] → [Outcome]

All share [X], but float other parameters
```

Projects 1 and 2 keep A and swap B1 for B2. Project 3 keeps B1 and replaces A with C. Each combination leads to its own outcome. He would write his lab's core strength in as X and fill the other slots with choices he is willing to change.